# Questions from a launch meeting about a Claude connector

A team has built an MCP server, published it to the open MCP Registry, and shared a custom connector install link, a URL that prefills Claude's **Add custom connector** dialog. The server isn't in Anthropic's directory.

**We're in the MCP Registry. Can people find us by searching in Claude?**
No. Discovery inside Claude comes only from a listing in Anthropic's directory, and listings elsewhere don't count. Directory connectors can be browsed and searched and show up as a named card with a logo. Ours has no in-product discovery and is labeled as custom.

**Will Claude ever recommend us in a conversation?**
Not as a custom connector. In-chat recommendations come from Suggested Connectors, which lets Claude bring up a connector relevant to the user's task, and custom connectors are never suggested.

**If we get listed, is there a form to join Suggested Connectors?**
There is no separate opt-in. Eligibility is automatic for every directory entry.

**Does the install link add us in one click?**
It only prefills the form. On claude.ai the dialog opens with our name and URL entered and a notice that those values came from an external link. The user reviews and confirms before anything is added, and signed-out users sign in first. The link neither bypasses that review nor grants our server permissions the user hasn't confirmed.

**Can we allowlist our own site so users skip the external link confirmation modal?**
Allowlisting external link destinations is something a directory connector can do. A custom connector can't allowlist destinations, so that too would require a listing.